The 1-hour cache duration is the setting to use on Claude Sonnet 5 and Claude Opus 5, in preference to keep-alive requests, which are `max_tokens: 1` calls that refresh the 5-minute prompt cache. In Anthropic's August 23, 2026, triage measurement, keep-alives on Claude Sonnet 5 cost 7.7% less than the 1-hour setting with 5% of turns paused and about the same with 10%. Claude Opus 5 showed no measurable difference at either share. With a pause of 6 minutes or more before every turn, keep-alives cost more on both models.